A couple buying their first flat have been pasting their questions about loan terms into Claude, and its answers are clearer than anything else they have read. One of them suggests signing on the strength of those explanations alone and skipping any further checking.

Anthropic's guidance points the other way. Users should not rely on Claude as a singular source of truth, and they should carefully scrutinize any high-stakes advice that Claude gives. A decision about a home loan is plainly high stakes for this couple. The caution exists because Claude can occasionally "hallucinate," which means producing responses that are incorrect or misleading, and such text might look correct while being very mistaken. They can keep using Claude to work through the terms, provided that they examine each important claim closely and confirm it independently before they commit to anything.